A travel coordinator named Mateo has Claude working through a hotel booking site in Claude in Chrome. Halfway in, the site stops and demands a number it has just emailed him. He would like to avoid leaving the task to dig through his inbox.

Claude can handle this lookup. When a site asks for a two-step verification code partway through a browser task, Claude can find the code in a connected app, such as the user's email, and fill it in. Two conditions apply in Mateo's case: his email has to be an app connected to Claude, and the code is filled only after he gives his OK. Anthropic's Claude changelog of December 18, 2026 describes the feature as generally available on Team plans and already available on Pro, Max, and Ultra plans.